`callTool` is the developer's function that executes a custom tool, and the `run` step of the Claude Managed Agents (beta) TypeScript reference loop wraps it so that a throw still gets reported:

```typescript
let text: string;
let isError = false;
try {
  text = await callTool(call.name, call.input, signal);
} catch (error) {
  text = `Tool failed: ${error}`;
  isError = true;
}
```

`run` then sends a `user.custom_tool_result` event with `content: [{ type: "text", text: text || "(no output)" }]` and `is_error: isError`, so an empty result is replaced by `(no output)`.